Enterprise plans support custom data retention for Claude.ai conversations and for Claude Cowork sessions alike. The CIO FAQ in Anthropic's Claude for legal adoption roadmap gives a figure in its answer on Zero Data Retention (ZDR): on those two surfaces, where ZDR does not apply, Enterprise plans allow custom retention windows that can be configured down to 30 days.